**Questions and answers: rejected keys, regions and names in the Claude API beta**

*What does the API return for an External Key ID that the organization has no active key for?*
It returns HTTP 400 with the error code `external_key_not_found` and the details object `BetaExternalKeyNotFoundErrorDetails`. The word "active" is part of the condition: the organization has no active External Key with this ID. The error message names the field.

*How is `external_key_provider_mismatch` different?*
That code concerns where the key is held. The External Key is held by a key management service that the endpoint does not take. The status is again 400, the details type is `BetaExternalKeyProviderMismatchErrorDetails`, and the message names both the field and the service that the endpoint does take.

*Why would a region code be refused?*
A request that names a region code which the control does not take from this organization gets `region_not_supported`, an HTTP 400 error. The message names the field, and the details come as `BetaRegionNotSupportedErrorDetails`.

*What if the rejected value is the name of an MCP server?*
The code is then `mcp_server_name_invalid`, with HTTP 400 and `BetaMCPServerNameInvalidErrorDetails`. The model does not accept a server name that the request uses, whether in `mcp_servers` or in an `mcp_tool_use` block. The server should be renamed in every place the request names it before the request is retried.